Productivity gains of 20 to 60 percent and a 30 percent cut in credit turnaround time followed when a retail bank applied AI agents to creating credit risk memos. Before that change, relationship managers had spent weeks going through ten different data sources by hand. The bank's results are one of the examples given in "Building Effective AI Agents," Anthropic's guide.